A user tells Samir that her uploaded skill was blocked, and he has no record of what happened. He has been asking people for screenshots.

Claude Desktop on 3P (third-party mode) can send scan results to the organization's own collector. The key `skillScanningEnabled` (since version 3.1623.0) runs a security scan on each skill or plugin a user creates or uploads. With that key on, `otlpEndpoint` set and `otlpDesktopLogLevel` at any value other than `off`, the collector gets one record for each finished scan.

Each record holds four things: the name, a scan id, the verdict and the model's summary. The summary may quote the scanned files, so text from a user's skill or plugin can appear in the collector. If Samir sees no records, he checks that the endpoint is set and that the log level is not `off`.